Cleanup automation at an esports tournament platform must wipe leftover secrets whenever a season's Kubernetes link between Claude and the bracket tools is retired. Some links were set up automatically and others by hand, and the developer would like to avoid two scripts.

For a Helm-deployed MCP tunnel on Claude Platform (research preview), one command handles both flows:

```bash
kubectl -n mcp-tunnel delete secret \
  mcp-tunnel mcp-tunnel-token mcp-tunnel-cert \
  --ignore-not-found
```

With programmatic access, the setup component created a single Secret named after the release, `mcp-tunnel` here. Without programmatic access, the operator created `mcp-tunnel-token` and `mcp-tunnel-cert` manually. The command lists all three names and deletes whichever exist.

This is the final teardown step, following `helm uninstall mcp-tunnel -n mcp-tunnel` and archiving the tunnel in the Claude Console. Claude Enterprise removes tunnels through its own steps.